**Able to send messages, unable to open the dashboard**

A developer on a hiking-trail app holds `roles/claude.user` on the team's Google Cloud project, and his trail-condition summaries come back without trouble. He now wants to look at the Claude Console and finds that his access doesn't get him in.

With Claude Models on Google Cloud (Anthropic managed), Google Cloud IAM decides who can open the Claude Console. Among the three predefined roles, only `roles/claude.admin` on the project allows it. When someone clicks **Open Claude Console** on the Claude page, Google Cloud checks their IAM access and then redirects the browser to `platform.claude.com`.

A separate obstacle is a Google page that says "Access blocked". That one goes to a Google Workspace or Cloud Identity administrator, who has to allow the Claude Console.